**Which of our keys outlive the people who leave?**

*I'm auditing API keys on Claude Platform before a round of departures, and I figured every key is tied to a human. Are there exceptions?*

There are two. Workspace keys, the legacy type that has no owner, go on working when a user is removed from the workspace. Service account keys also carry on, even when the user who created them is removed. What a service account key depends on is the service account: take that account out of a workspace, and its key stops working there shortly afterward. Compare this with personal keys, which stop working in a workspace shortly after their user is removed from it, and keys in the Claude Code workspace, which stop when the member who created them is removed.